**Where should we start modernizing our COBOL system, and does its size matter?**

Anthropic recommends beginning with a single component or workflow that has clear boundaries and moderate complexity. Use AI to analyze and document it thoroughly, plan the modernization with your engineers, implement incrementally with testing at each step, and validate carefully. According to Anthropic, starting this way builds organizational confidence and surfaces the adjustments that your particular systems need. On size, the company says that its approach to AI-assisted COBOL modernization works for systems of any size.